**I never set `anthropic-version` myself. Am I still affected by the breaking changes?**

We only use the Anthropic SDK and the `ant` CLI, and a dependency bump to the new majors is queued.

**Answer:** Yes, because the SDK and CLI set the header for you. Earlier versions sent `anthropic-version: 2023-06-01` with every request. The new major versions, such as Python SDK 2.0.0, TypeScript SDK 1.0.0, and CLI 2.0.0, send `2026-10-21`, and so do their Amazon Bedrock and Google Cloud clients. The removed parameters (`temperature`, `top_p`, `top_k`) and the old field names are also gone from SDK types and from CLI flags and output. One warning: on Amazon Bedrock, `2026-10-21` is available only for Claude 4.7 and later models, so keep calls to models numbered 4.6 or lower on your current SDK version.